Four models separate the Claude API's task budget support from that of one cloud platform, and all four are Mythos models: Claude Mythos 5.2, 5.1, 5 and Claude Mythos Preview. What is left for this Messages API beta, which sets an advisory token amount for an agentic loop, is three Fable models (5.2, 5.1, 5), five Opus models (5.6, 5.5, 5, 4.8, 4.7), two Sonnet models (5.6, 5.5) and Claude Haiku 5.5. The platform with these 11 is Claude Platform on AWS.